The Datadog API reference in the `datadog-api` skill of Anthropic's claude-tag-plugins repository gives one check for a `400` response from the Datadog API: see whether the request is missing or over-including the JSON:API envelope, the `data` wrapper around a payload. Incidents, users, downtime, notebooks and spans endpoints use the wrapper, whereas v2 logs and events search take a flat body.

```
{"data": {"type": "...", "attributes": {...}}}   # with envelope
{"filter": ..., "page": ...}                     # flat
```